**I like my terminal beside my code. Is the layout in Claude Code Desktop fixed, and is there even a terminal?**

The layout is adjustable, and there is a terminal. In Claude Code Desktop, the Code tab of the Claude desktop app, you can drag the chat, diff, terminal, file, and browser panes into whatever arrangement you want. You could, for example, put the diff next to the chat while you review Claude's edits.

Press **Ctrl+\`** (Control plus the backtick key) to open the terminal and run commands alongside your session. To look at a file, click its file path and it opens. The terminal pane and the file pane can then be dragged side by side.